The data plugin in anthropics/knowledge-work-plugins, Anthropic's GitHub repository of Claude plugins, queries, visualizes and interprets datasets. In practice it writes SQL, runs statistical analysis, builds dashboards and validates work before it is shared. Its seven connectors to external tools are Snowflake, Databricks, BigQuery, Definite, Hex, Amplitude and Jira.